**`get_thread` in the contract-review skill**

`get_thread` is a Gmail MCP connector tool used by the contract-review skill of Anthropic's Small Business plugin. The skill tells Claude to call it after the user has confirmed which email holds the contract. Its role is to fetch the full email thread, and Claude then locates the attachment within that thread and reads it. In the skill's list of what to do with search results, this is the third and last step.